Government organizations that wanted visibility into their Claude usage and an estimate of what it costs got that capability on Dec 17, 2026. A beta entry in the Claude changelog from that date gave Organization Owners two routes to the numbers: viewing them directly, or pulling identical figures programmatically through an interface called the Analytics API. Both routes are marked beta, and together they form the usage and estimated spend views in Claude for Government.